**Separating Claude Code's own commands from custom ones in the TypeScript Agent SDK**

Commands can come from Claude Code or from a user, project, plugin or MCP server. On Agent SDK v0.3.277 or later, a row has `builtin: true` if it is Claude Code's own command and `/name` runs it. Custom commands lack the field, as does any bundled command that a custom one has replaced by name.

```typescript
const own = commands.filter((c) => c.builtin === true);
```

Here `commands` is an array of rows that also carry `name`, `description`, `argumentHint` and optional `aliases`; the TypeScript Agent SDK types each row as `SlashCommand`.